**Can I mark a customer as unrestricted when I create their Claude API user profile?** *I want new accounts to start in a clean state.*

No. Enforcement state belongs to Anthropic, and your create request must leave out three fields: `programs`, `enforcement_status` and `enforcement_actions`. Anthropic sets all of them itself.

The two enforcement fields report restrictions or bans that Anthropic has open on the user profile, the record that represents one of your end customers. You read them from responses. The documented example of a freshly created profile contains these values:

```json
"enforcement_status": "unrestricted",
"enforcement_actions": []
```

What you can send to `POST /v1/user_profiles` is `access_type`, `name`, `metadata` and `external_user_details`.